Failed payments, transaction disputes and account issues each call for an investigation of several steps, and at the European neobank bunq those investigations are planned and carried out autonomously by an AI model. Receipts are handled and documents verified automatically as well, by means of image recognition. The model that bunq uses for both kinds of work is Claude, as Anthropic's customer story about the bank reports.